**I didn't pick latency as a display column when I built my eval. Now I want to hill-climb on speed. Is that a problem?**

It is easy to fix, but it has to be done. In a hillclimb on a Claude-powered app (iterating on changes against a fixed eval), the goal forces the column. For a latency goal, `latency_s` must be in `perf_fields` in `_state.json`, the file that holds the loop's state. For a cost goal, `cost_usd` must be there. Your display choices from when the eval was built don't override this, so check `perf_fields` once the goal is agreed and add `latency_s` if it is missing.